**I got the email saying my company's Claude Enterprise plan has claimed my personal account, but where do I actually pick an option?**

Look for a banner at the top of Claude, either on the web or in Claude Desktop. Its title is "Choose what happens to your personal data," and clicking "See options" lets you make your choice.

This banner is the in-product notification for an Enterprise domain claim, in which your admin's action closes the personal Claude accounts on your company's email domain. It shows up in your personal account. If you have already joined your organization in Claude, it appears there as well.